The transcript of a Claude Managed Agents session stays in place until you delete it, since sessions are stateful resources. This holds for sessions whose streams use event deltas, the beta feature that previews response text during generation. The eligibility status for zero data retention (ZDR) is "not eligible", and the only case outside that rule is self-hosted Managed Agents under Legacy ZDR.